Late in a migration, a site reliability engineer needs to change one tracing setting on a monitoring feed that his company set up for the Claude API months ago. He worries that sending only that one value will reset everything else.

It will not. The feed is a telemetry destination, an OpenTelemetry destination registered through the Claude API's beta Telemetry Destinations endpoints. Create and update requests set its trace settings with `BetaTelemetryDestinationTracesParams`, and a field left out is treated differently in the two cases. On update, an omitted field keeps its stored value. On create, an omitted field takes its default.

He can therefore include only the trace setting he wants changed in an update:

```
POST /v1/organizations/telemetry_destinations/{destination_id}
```

Registering a fresh destination with `POST /v1/organizations/telemetry_destinations` and the same partial settings would fill the omitted fields with defaults.